# Support thread: "Do we need two code paths for global and US routing?"

**Question.** Our storefront is in PHP and our back office is in Ruby. Both call Claude Opus 4.6 through Amazon Bedrock's `bedrock-runtime` endpoint with the Anthropic SDKs. We want to run each app against either the global endpoint or the US regional one. How much code has to be duplicated?

**Reply.** None of the request code. The model ID picks the route: `global.anthropic.claude-opus-4-6-v1` gives global cross-region inference, and `us.anthropic.claude-opus-4-6-v1` gives the US regional endpoint, also labelled CRIS. The Rust SDK follows the same pattern if you add a Rust service.

In PHP, `fromEnvironment()` on `Anthropic\Bedrock\Client` builds the client:

```php
<?php

use Anthropic\Bedrock;

$client = Bedrock\Client::fromEnvironment();

$message = $client->messages->create(
    maxTokens: 256,
    messages: [
        ['role' => 'user', 'content' => 'Hello, world']
    ],
    model: 'us.anthropic.claude-opus-4-6-v1',
);
```

In Ruby, the class is `Anthropic::BedrockClient`:

```ruby
require "anthropic"

client = Anthropic::BedrockClient.new(aws_region: "us-west-2")

message = client.messages.create(
  model: "us.anthropic.claude-opus-4-6-v1",
  max_tokens: 256,
  messages: [{role: "user", content: "Hello, world"}]
)
```

Calling `Anthropic::BedrockClient.new` with no arguments also works, and then the default credentials resolve the region from `AWS_REGION`.

Before you ship, check three points:

- A `us.` request must go to an AWS region that the prefix covers, such as `us-west-2`.
- The regional route carries a 10 percent premium over global on Claude 4.5 and later models outside AWS GovCloud.
- Keep both SDKs pinned at the versions you use today. The latest SDK version defaults to API version `2026-10-21`, and Bedrock requests that send it to models numbered 4.6 or lower can return a 400 error.